The risk of an unread fix landing is why Claude's PR Steward, by default, doesn't begin unprompted on a listed bot's pull request that GitHub is set to merge automatically. Someone with write access can get it going with an `@claude steward` comment, but the same risk comes along: whether a review happens ahead of the merge depends on your branch rules. When a bot's pull request is skipped this way, the GitHub setting responsible is auto-merge.